**Keeping personal Claude Code overrides out of commits**

Whether your personal, per-project Claude Code settings can end up in a commit depends on who made the file. When Claude Code itself first writes it, an entry goes into your global git excludes and no further step is needed. A hand-created copy that Claude Code hasn't written to yet needs an entry from you in `.gitignore`:

```
.claude/settings.local.json
```

The file in question is the project local settings file, `.claude/settings.local.json`.